**User-level CLAUDE.md**

The user-level CLAUDE.md is a Claude Code memory file that lives in your configuration folder rather than in a project's root directory. It is just for you, and it applies across all of your projects. That scope makes it the place for personal preferences, as opposed to the project-level CLAUDE.md, which is shared with the team.